A recipe-research app attaches its web search restrictions to every Messages API request. The team is moving to Claude Managed Agents and plans to copy that tool block over unchanged, including 80 approved cooking sites and a limit on the number of searches.

The `web_search` and `web_fetch` tools in Managed Agents share the `allowed_domains` and `blocked_domains` vocabulary of the Messages API web search and web fetch server tools. The differences are a 64-entry cap per list, no path on `web_fetch` domains, and no `max_uses`, `citations` or `cache_control`. The settings also move from per-request to once on the agent:

```json
{
  "type": "agent_toolset_20260401",
  "configs": [
    { "type": "web_search", "name": "web_search", "enabled": true, "allowed_domains": ["example.com"] }
  ]
}
```

The team trims its list to 64 domains, drops the three unsupported fields, and strips paths from any `web_fetch` entries.